Analytics chat, Claude's Enterprise plan feature for usage questions, reports on the last 30 days by default. You change the window by stating a range in the question itself. For example, "show me daily spend since January 1" starts the period at that date, and phrases such as "for March" or "year to date" work as well.